**Q: IT handed me two ports for our mail server, 465 and 587. Does it matter which one the self-hosted Claude Managed Agents server uses?**

It matters: put `587` in `mail.port`. The other choice is treated as a settings error. With `465` configured, the server log shows a message containing `mail.port: 465 is a port for TLS from the first byte`, and the `check-mail` command reports the same thing.

If you've already entered `465`, change the value to `587` and restart the server. Also confirm with IT that the mail server offers STARTTLS on the port you use. When it doesn't, a different error shows up, `the server does not offer the upgrade`.